The "SDK Error Codes Quick Reference" in the partner-built Zoom plugin (anthropics/knowledge-work-plugins) lists five codes of the Zoom Video SDK for Windows with their common causes. Code 0 is Success and has no cause attached. Code 1, Wrong_Usage, commonly comes from calling a method in the wrong state. Code 2, Internal_Error, points to video that is not ready or a subscription made too early. Code 7, Invalid_Parameter, is tied to a NULL pointer or a bad HWND (window handle). Code 8, Call_Too_Frequently, means a `Sleep()` is needed between calls.